**How do I control when Claude Desktop comes back to my bootstrap server for fresh config? And is the timestamp in seconds or milliseconds?**

Add the optional numeric `expiresAt` field to the JSON your server returns. It is a Unix epoch time, a point in time and not a duration, after which the client should re-fetch the document. Both units work: a number ≥ 10¹² is read as milliseconds, and anything smaller is read as seconds. In this flat-format response the value is below that threshold, so it counts as seconds:

```json
{
  "inferenceProvider": "gateway",
  "inferenceGatewayBaseUrl": "https://llm-gateway.example.corp",
  "expiresAt": 1778700000
}
```

Leave `expiresAt` out and Claude Desktop caches the response for 1 hour.